Each finding in an automated review should say why it matters and point to the exact code, and Anthropic's Code Review Plugin formats its comment to do both. An entry from the README's example shows the pattern:

```markdown
2. Memory leak: OAuth state not cleaned up (bug due to missing cleanup in finally block)

https://github.com/owner/repo/blob/abc123.../src/auth.ts#L88-L95
```

The parenthesis gives the reason, here the bug's cause and elsewhere a violated CLAUDE.md guideline, and the link carries the full commit SHA and line range. Such numbered entries sit beneath a "Code review" heading and a count of the issues found.